A game developer, Chen, has a multi-step asset-checking skill that worked until he added `context: fork` to isolate it. Invoked from his terminal, it now stalls at one step because a tool it relies on isn't available.

In Claude Code, `context: fork` runs a skill in a new subagent, and in an interactive terminal session that subagent goes to the background by default. A backgrounded fork gets the narrower tool set that applies to background subagents. Subagents that fork the conversation are exempt from that narrowing, but a skill's subagent is a regular agent type, so the exemption doesn't cover it.

Since a step depends on a tool outside the narrower set, Chen keeps the full tool set this way:

```yaml
context: fork
background: false
```

Claude Code then waits for the skill's result rather than running it in the background.